**Can I tell when a Managed Agents conversation gets summarized?**

*My long-running agent has a huge history by now. I figured any shrinking of the conversation happens silently, so there's nothing I can log. True?*

There is an event for it. Claude Managed Agents emits `agent.thread_context_compacted` when the conversation history was summarized to fit the context. The event includes `pre_compaction_tokens`, which lets you see how much was squeezed.

To log these moments, watch for that event type wherever you read session events, whether by streaming from `GET /v1/sessions/{id}/events/stream` or by polling `GET /v1/sessions/{id}/events`. Record `pre_compaction_tokens` together with the event's `processed_at` timestamp, and you can locate the points in a long run where the history was condensed.